**Using `tag_session()` with `list_sessions()`**

`tag_session()` and `list_sessions()` in the Python Agent SDK work together as a way to retrieve sessions by label. The first writes a tag to a session. The second returns session records, each with a `tag` field holding the user-set tag or `None`, and your own code compares that field to the value you want.

```python
from claude_agent_sdk import list_sessions, tag_session

# Tag the most recent session
sessions = list_sessions(directory="/path/to/project", limit=1)
if sessions:
    tag_session(sessions[0].session_id, "needs-review")

# Later: find all sessions with that tag
for session in list_sessions(directory="/path/to/project"):
    if session.tag == "needs-review":
        print(session.summary)
```